# The Client-Report Skill in Anthropic's Financial Services Repository

Anthropic's GitHub repository anthropics/financial-services holds reference agents, skills and data connectors for investment banking, equity research, private equity and wealth management. One of its skills, `client-report`, belongs to the meeting-prep-agent plugin and is defined in the file `plugins/agent-plugins/meeting-prep-agent/skills/client-report/SKILL.md`. Its purpose is to generate professional, client-facing performance reports containing portfolio returns, allocation breakdowns and market commentary. The reports are meant to suit quarterly or annual distribution.

The skill's description lists five trigger phrases: "client report", "performance report", "quarterly report for [client]", "generate reports" and "client statement".

Its workflow has eight steps in a fixed order:

1. Report parameters
2. Performance summary
3. Allocation overview
4. Holdings detail
5. Market commentary
6. Activity summary
7. Planning notes
8. Output

The first step defines who and what the report covers. Steps two to four present the numbers, steps five to seven supply commentary, account activity and planning, and the last step produces the files.

Three deliverables are named in that final step. The first is a PDF report of 8-12 pages that carries the firm's branding. A Word document is also produced so that the report can be customized. An Excel data appendix is optional.

The repository's README states that its agents draft analyst work product for review by a qualified professional, that they do not make investment recommendations, and that every output is staged for human sign-off. It also says that nothing in the repository constitutes investment, legal, tax or accounting advice.